Two arguments, rather than one, go into the forwarding call when middleware is written for the Anthropic Java or C# SDK. Middleware intercepts requests and responses and passes each request to a next handler. Java sends request options along with it: `nextClient.execute(request, requestOptions)`. C# sends a cancellation token: `next(request, cancellationToken)`. To install a pair of middleware while creating the client, Java code writes `.addInterceptor(first).addInterceptor(second)` and C# code writes `Handlers = [first, second]`.